**Why would JAKALA run Claude through AWS or Google Cloud when it can call the API directly?**

JAKALA's Marco Di Dio Roccazzella tied the choice to client approvals. In Anthropic's case study, he said most of the company's enterprise clients have already settled their AI procurement, security review and data-governance frameworks around AWS or GCP. "Going through Bedrock or Google's Agent Platform meant we inherited those controls," he said. "In regulated verticals, this collapsed a process that historically took months into weeks." JAKALA, a Milan-based data and AI company, picks whichever surface matches each client's infrastructure: Claude on Amazon Bedrock, Claude on Google Cloud Agent Platform, or the Claude Platform directly with the API.